`client.beta.agents.update` is the Python SDK method for changing an agent in Claude Managed Agents (beta). Passing `version=agent.version`, where `agent` is the previously returned agent object, makes the call apply only if the agent remains at that version. The new version number is available as `updated_agent.version`. Dropping the `version=` argument makes the update unconditional.

```python
updated_agent = client.beta.agents.update(
    agent.id,
    version=agent.version,
    system="You are a helpful coding agent. Always write tests.",
)

print(f"New version: {updated_agent.version}")
```